**The `admin-ip-allowlist-2026-10-22` beta header**

`admin-ip-allowlist-2026-10-22` is the value that the `anthropic-beta` header must contain on every request to `GET /v1/organizations/ip_allowlist`, the Claude API endpoint that reads an organization's IP allowlist. The IP Allowlist API is in beta, and the header is not optional:

```
anthropic-beta: admin-ip-allowlist-2026-10-22
```

Leaving the header out produces a `404` response. Sending the header is not enough on its own, since a request from an organization that has not been enabled for this beta also gets `404`.